**The changeover gap for a Legacy ZDR workspace**

A team behind a meeting-notes product has a long-running workspace on Claude Platform that's on Legacy Zero Data Retention (ZDR). They're giving it a Google Cloud Storage bucket of their own for the first time, and the lead developer asks what Anthropic keeps between making the change and the change taking effect.

The bucket is customer-owned storage in Enterprise Frontier Safeguards (EFS), a beta offering that holds a workspace's Sealed Safety Data in your own cloud account. Ordinarily, that data might go to Anthropic-managed storage until new objects arrive in the bucket and 10 more minutes pass.

This team's case is an exception. On Claude Platform, when an existing workspace on Legacy ZDR gets its first bucket, Anthropic retains no more of that workspace's data than on Legacy ZDR until the change takes effect. The exception covers existing workspaces and their first bucket only.